A front-end lead is reviewing a React component for a real-estate firm's virtual tours. The component must follow other people's cameras going on and off, and she wants to be sure it stops listening once it unmounts.

The React pattern in the Zoom plugin's Video SDK Web reference (partner-built, in anthropics/knowledge-work-plugins) gives other participants their own `useEffect`, separate from the local video, with dependencies `[client, stream]`. It subscribes to `peer-video-state-change`, the Zoom Video SDK for Web event for another participant's video changing state:

```typescript
useEffect(() => {
  if (!client) return;

  const handleVideoChange = async (payload) => {
    const { action, userId } = payload;
    if (action === 'Start') {
      const element = await stream.attachVideo(userId, VideoQuality.Video_360P);
      // Append to appropriate container
    } else {
      await stream.detachVideo(userId);
    }
  };

  client.on('peer-video-state-change', handleVideoChange);
  return () => client.off('peer-video-state-change', handleVideoChange);
}, [client, stream]);
```

Video is attached on `'Start'` and detached for any other action. The returned function removes the listener with `client.off`.